**Our MCP server's Protected Resource Metadata lists its internal hostname, since that's what the server knows itself as. It's reached through an MCP tunnel, though. Does that matter for Enterprise Managed Auth?**

Yes. Enterprise Managed Auth, the Claude Team and Enterprise feature that auto-connects an organization's users to a connector, uses a `resource` value to name the MCP server that the access token is for. When the server is behind an MCP tunnel, publish the connector's tunnel URL as `resource`, for example `https://docs.abc123.tunnel.anthropic.com/mcp`.

If your Protected Resource Metadata names an internal hostname, Claude doesn't send that value. It sends the origin of the connector's tunnel URL instead, and an origin that you don't publish fails the **Resource** check on the identity assertion.